An admin spreading Claude through a company needs people inside each department who will try things out for colleagues and carry feedback and blockers back to the rollout team. The right candidates already benefit heavily from AI in their own work, whether the tool is Claude or something else. They want to build and run experiments that serve their teammates, and they have the admins' trust as a feedback channel. Claude Academy's rollout playbook calls these people champions.